`CitedText` is the property shared by four citation types in the Claude API C# SDK, and it holds the passage that Claude cited. The fields that say where the passage sits are different on each type:

- `CitationCharLocation` has `StartCharIndex` and `EndCharIndex`.
- `CitationPageLocation` has `StartPageNumber` and `EndPageNumber`.
- `CitationContentBlockLocation` has `StartBlockIndex` and `EndBlockIndex`.
- `CitationsSearchResultLocation` has `Source`.

To read a position field, first unwrap the citation to its specific type.